`nodeSelector` and `tolerations` are the two parts of the required `scheduling` block in the `runc` RuntimeClass for self-hosted Claude Managed Agents on Kubernetes (`runc` is the standard container runtime):

```yaml
scheduling:
  nodeSelector:
    cma.anthropic.com/sandbox-node: "true"
  tolerations:
    - key: cma.anthropic.com/sandbox-node
      operator: Equal
      value: "true"
      effect: NoSchedule
```

The selector corresponds to the node label `cma.anthropic.com/sandbox-node=true`. The single toleration corresponds to the node taint `cma.anthropic.com/sandbox-node=true:NoSchedule`. Without the block, sandboxes can run beside other workloads.